**Q: Do Claude Code artifacts eat more tokens than plain answers? Mine feel expensive.**

They do. Generating an artifact, the interactive page Claude Code publishes to claude.ai, uses output tokens like any other response, and a styled page is more token-intensive than the same content as terminal text. The main contributors are inline CSS, JavaScript for interactive controls, and especially images embedded as data URIs. Three habits lower the cost:

- For diagrams, prefer SVG, or HTML and CSS, over embedded raster images.
- Leave out interactivity you don't need.
- Have the page summarize large datasets instead of inlining them in full.

Since data-URI images stand out among the contributors, start by replacing those.